`prepare_adata()`, `train_scvi()` and `auto_select_model()` are three importable functions in `scripts/model_utils.py`, a file of the scvi-tools skill in Anthropic's bio-research plugin. `prepare_adata()` performs data preparation, which covers quality control (QC), selection of highly variable genes (HVGs) and layer setup. `train_scvi()` trains a model, either scVI or scANVI. `auto_select_model()` suggests the best model.